The investment banking plugin is an Anthropic-built finance plugin for Cowork that helps bankers with deal workflows. Anthropic names three such workflows: reviewing transaction documents, building comparable company analyses and preparing pitch materials. It is one of the four function-specific plugins among Anthropic's five finance plugins and is available in Anthropic's public finance plugin repository.